In adaptive thinking, the decision about whether to reason before answering belongs to Claude and is made afresh for every request to the Claude API. As a result, thinking does not occur on all requests. A single conversation can hold both kinds of turn, some with thinking and some without it. The name `adaptive` identifies a thinking type.